**I'm new to this. While signing in to my company's Claude apps gateway, the browser told me "This request came from another site and was blocked". Did I do something wrong, or is the gateway broken?**

The gateway is working as designed. That message appears when a form is submitted to the gateway by POST from a different site, and the request is blocked as protection against cross-site request forgery (CSRF), an attack in which one site submits a request to another on your behalf. You should expect it when the sign-in page is embedded in another page or is being shown through a proxy.

To get past it, open the verification link directly in your browser, outside any embedded or proxied view, and sign in from there.